`irm https://claude.ai/install.ps1`, run by itself in PowerShell, prints Claude Code's install script to the terminal and installs nothing. It is only the download half of the command, and piping it to `iex` supplies the half that executes it:

```powershell
irm https://claude.ai/install.ps1 | iex
```

CMD has a matching trap on Windows. `curl -fsSL https://claude.ai/install.cmd` without `-o` prints the batch script instead of saving it, so the complete command is required:

```batch
curl -fsSL https://claude.ai/install.cmd -o install.cmd && install.cmd && del install.cmd
```